An organization that wants Claude Code sessions limited to Opus and Sonnet models names them as `"opus"` and `"sonnet"` in an array in its managed settings file. The Default option can be brought under the same restriction with a second, boolean key. The array is `availableModels`, the boolean is `enforceAvailableModels`, and administrators deploy them together in `managed-settings.json` like this:

```json
{
  "availableModels": ["opus", "sonnet"],
  "enforceAvailableModels": true
}
```